The developer of a DevOps chatbot wants an engineer to click "approve" before the agent does anything risky, and he needs to know how to tell which actions are held for sign-off. Claude Managed Agents (beta) can pause a session in two cases: when the agent calls a custom tool, which the application runs itself, and when a tool call needs confirmation under a permission policy.

Either way, the call arrives on the session's event stream as an `agent.custom_tool_use`, `agent.tool_use` or `agent.mcp_tool_use` event. His code checks the call's `evaluated_permission` value, spelled `evaluatedPermission` in Java and PHP and `EvaluatedPermission` in C# and Go. A value of `ask` means the bot should show the approve button and then send a `user.tool_confirmation` event, with the call's event ID in `tool_use_id` and `result` set to `"allow"` or `"deny"`. The session continues once every blocking call has been resolved.